To handle Claude's reply in Python as streamed text, a program loops over the stream's text attribute, which is named `text_stream`:

```python
for text in stream.text_stream:
    print(text)
```

Here `stream` stands for the stream that the request produces. In the `anthropic` library for Python, as documented in July 2024, the call that makes that streaming request is `client.messages.stream()`.